**Questions and answers for a buyer considering BlackLine Systems**

*Where can BlackLine Systems be bought?*

It is available through the Claude Marketplace. The listing invites prospective buyers to contact the team to find the right path for their organization.

*Does an existing Anthropic commitment count toward the purchase?*

Yes. An organization that already has an Anthropic commitment can apply it to BlackLine Systems.

*Who is the product for?*

BlackLine positions itself as the Agentic Financial Operations Platform for the Office of the CFO (chief financial officer). Its intended users are finance and accounting teams, which it says it helps to connect data, automate complex processes and orchestrate work across the financial ecosystem.

*Which AI powers BlackLine?*

Two names are given: Verity AI and Claude. The Claude Marketplace listing says that BlackLine pairs advanced AI capabilities with deep financial process expertise and built-in controls, and that the goal is to raise efficiency, accuracy and confidence throughout financial operations.

*What does orchestration mean in BlackLine's description?*

Under the label "Orchestrate financial workflows," the listing says that the platform coordinates AI agents, people and processes across complex financial operations.

*Do finance teams hand control to the AI agents?*

According to the listing, they do not. It claims that BlackLine's coordination reduces manual effort "while keeping finance teams in control."